The `container` parameter of a Claude Messages API request carries a container ID from an earlier response into the next call. It matters when continuing after `pause_turn`, the stop reason for a server-tool loop that reached its iteration limit. If the paused response includes a `container`, pass its ID back. Omitting it makes the next request start a new container, and files from earlier in the turn are lost. In Python:

```python
messages.append({"role": "assistant", "content": response.content})
continuation = client.messages.create(
    model="claude-opus-5-6",
    max_tokens=4096,
    messages=messages,
    tools=tools,
    container=response.container.id,
)
```